Switching to a cheaper model before enabling prompt caching puts Claude API cost work in the wrong order. The model switch risks weaker results, while caching saves money and leaves results as they were. Changes that carry no quality cost are therefore exhausted before any change that does, a group that also includes budgets, effort and multi-model architectures. The quality-neutral changes are called free wins, and the ones held until afterwards are called tradeoff levers.